**Q: I'm about to embed Zoom meetings in a React Native iOS app. What does the sample project's Podfile actually have in it?**

The iOS setup notes for the Zoom Meeting SDK React Native wrapper report two things about the Podfile in the package's sample project: it includes React Native integration, and it includes the required permissions pods. Those notes belong to the partner-built Zoom plugin, a Claude plugin for planning, building and debugging Zoom integrations, kept in the anthropics/knowledge-work-plugins repository on GitHub. They present this as something observed in the sample project, and they don't list the individual pods by name. To see the exact entries, open the sample project's Podfile itself.